The menu item that starts with **Show in** leads to a skill's folder, which lets a Claude for Government user change or delete one file of a skill that has several. In Claude Desktop, go to **Plugins > Skills** (**Customize > Skills** on earlier versions), open the skill, and select that item in its three-dot menu. Open the highlighted folder and change or delete the file. Then return to Claude Desktop, select **View > Reload** (F5 on Windows), and start a new chat.